When a member of a Claude Enterprise organization wants a whole group to get a skill or plugin, two things have to be in place. The target group needs "Share resources with this group" switched on, and the organization needs to have enabled the control for group-wide sharing, which starts out off. That control is called Share with groups, one of the four that govern how skills spread.